The day after a network change, a backend developer named Tomás finds that Claude can no longer pull up library documentation pages while he works in the Code part of the desktop app. The documentation sites load fine in his browser. His company recently left Claude Enterprise for Claude Desktop on 3P, where inference runs on a third-party provider, and IT has just blocked api.anthropic.com.

The cause is a check that Web Fetch makes. In Code sessions, Web Fetch checks each domain with api.anthropic.com and refuses the fetch if it can't complete that check. His admin fixes this by setting `skipWebFetchPreflight` to `true`, which should be done before api.anthropic.com is blocked. Organizations on the Enterprise Admin Console shouldn't block that host in the first place.